**Q: I keep seeing `openWorldHint` next to MCP tool definitions and honestly have no idea what "open world" is supposed to mean here. What does it tell a client?**

It tells the client that the tool interacts with external entities. `openWorldHint` is one of the four tool annotations listed in the best practices reference of the mcp-builder skill (anthropics/skills repository), which recommends providing annotations so that clients can understand how a tool behaves. The value is a boolean, and it defaults to true. The other three annotations are `readOnlyHint`, `destructiveHint` and `idempotentHint`. Treat `openWorldHint` as a hint only: annotations are not security guarantees, and MCP clients should not make security-critical decisions based solely on them.